**Q: User-assigned managed identity. Which value identifies it in an Anthropic federation rule, and where is it shown?**

The Object (principal) ID. It is a GUID that appears as both the `sub` and `oid` claims in the Microsoft Entra token the identity receives, and it is what the federation rule matches when the workload federates with the Claude API.

For a user-assigned identity, open the managed identity resource itself in the Azure portal and read **Object (principal) ID** on its **Overview** page. In the general case, the value is on the **Identity** page of the resource that has the identity. Looking among app registrations won't help: a managed identity exists in Microsoft Entra ID only as a service principal and has no app registration.